A digital agency builds Claude-powered tools for a bakery, a law office and a bike shop, and wants the bike shop's spend alone. Whether that is measurable depends on how the projects were set up. Both endpoints of the Usage and Cost Analytics API, `GET /v1/organizations/analytics/usage` and `GET /v1/organizations/analytics/cost`, can be scoped with `api_key_ids[]` or `workspace_ids[]`:

```
GET /v1/organizations/analytics/usage
  workspace_ids[]=<the bike shop's workspace ID>
```

This works where projects are already separated by API key or workspace. If all three clients run through one key in one workspace, their traffic is blended, and per-project keys or workspaces become a prerequisite for measuring any single project's spend. The agency would create that separation first, then measure. A Claude Enterprise organization can't split by API key or workspace, so these per-key and per-workspace reads don't apply there.